ADVISABLE update is the label that the ai-governance-legal plugin's policy-monitor skill (anthropics/claude-for-legal) assigns to a gap where the AI policy is silent on a practice but not in conflict with it. The practice is defensible without updating the policy, but cleaner with an update. The skill treats such an update as important when the practice affects external parties or creates a reasonable expectation.